Graduate students talk through thesis chapters with a writing coach built on the Claude API, often for dozens of turns. Prompt caching is already on, but the app still uploads the whole, ever-longer conversation with each new message.

Two different problems are in play. Prompt caching targets a long prompt being read again on every call. Message threads target a long, growing conversation being uploaded again on every call, and they are added on top of caching, not in place of it. The coach fits message threads, so caching stays on and threads are the next change to try and measure.

Three cases call for skipping message threads or watching closely: one-call tasks, such as the app's single-shot title suggester; code that rewrites history, such as a feature that edits earlier turns; and workloads that need context editing or compaction.